Nobody types anything to Claude in the product that a parts-catalog company sells. Distributors upload spreadsheets, a background job has Claude write product descriptions from them, and the results appear in a table. There is no chat box and no instruction field. The developer responsible for onboarding distributors assumes the checklist from the company's chat product carries over unchanged.

The company serves Claude through Claude Models on Google Cloud (Google managed) with Enterprise Frontier Safeguards (EFS), which is in beta (Google Cloud calls it Preview) and stores retained prompts and responses in the company's own bucket. EFS lists this kind of product among the special cases that change onboarding. When the people who use a product can't prompt the model, separate EFS rules for those products apply. The developer should read and follow those rules when onboarding each distributor as an end customer.